Someone reading an SDK error should be able to act on it, so the text has to say which option is involved, where the option's value came from, and how to fix the problem. Checks don't share one message: every check that fails gets separate wording, which includes the real value unless it is a secret. This requirement for actionable error text applies to all client libraries and appears in the `CLAUDE.md` guide for contributors to anthropic-sdk-typescript, Anthropic's TypeScript SDK repository.